Each department using an internal meeting-notes tool has its own Claude API key. The Python code builds one shared client with a default key and swaps in the department's key per call:

```python
extra_headers={"X-Api-Key": other_key}
```

Following an upgrade, the developer inspects a request and finds two keys in it. The Python, TypeScript, Go and PHP SDK versions for API version `2026-10-21` send the client's key in `Authorization`, so setting `X-Api-Key` on one request no longer replaces it: both keys go out. The same happens with TypeScript's `headers: { "X-Api-Key": otherKey }`, Go's `option.WithHeader("X-Api-Key", otherKey)` and PHP's `'extraHeaders' => ['X-Api-Key' => $otherKey]`.

The Claude API expects one credential for each request. In Python, the fix is to override the header that now holds the key:

```python
extra_headers={"Authorization": f"Bearer {other_key}"}
```